A long-term substitute has just taken over a sixth-grade science class. He has no quiz results or notes on the students, yet he needs support materials for those who are behind. What should those materials assume?

When no formative assessment data is available, the science reference of Anthropic's `k12-lesson-differentiation` skill (anthropics/k12-teacher-skills repository) has Claude design for a default below-level profile. This student can observe the phenomenon but cannot yet name the mechanism, which the reference calls "perceptual access without explanatory language." The student likely holds at least one common misconception for the lesson's DCI, its disciplinary core idea. The student can produce an observation but needs structure to connect it to a model or a CER (claim, evidence, reasoning) response independently. Finally, the proximate conceptual prerequisite may not be secure. The substitute's below-level materials are built around those four assumptions.